A newcomer to Claude Managed Agents might try to open a session straight away, before anything else has been defined. That order is backwards, because every session points at an agent that was made earlier. The step to take first is `agents.create()`, spelled `client.beta.agents.create` in the Anthropic Python SDK. Only when it has returned an agent, or an agent ID from earlier setup is on hand, does `client.beta.sessions.create` have something to put in its `agent` argument.